# Troubleshooting log: three surprises while climbing the Sonnet line

A research agent on the Claude API moved from Claude Sonnet 4.6 to Claude Sonnet 5 and later to Claude Sonnet 5.5. These entries record what the team saw at each step.

**Token counts jumped on Sonnet 5 although prompts were unchanged.**
Cause: Sonnet 5 has a new tokenizer that produces about 30% more tokens than Sonnet 4.6 for the same text. A document measured at 50,000 tokens becomes roughly 65,000. Sonnet 5.5 uses the same tokenizer, so the second move needs no such adjustment. Both models offer 1M context and 128K output at $2 / $10 per million tokens; Sonnet 5.5 differs in having cache reads at $0.10.

**The model was thinking although no request asked for it.**
Cause: omitting `thinking` runs adaptive thinking on Sonnet 5, as it does on Claude Opus 5, and adaptive thinking is on by default on Sonnet 5.5. Sonnet 5 accepts effort levels `low`, `medium`, `high`, `xhigh` and `max`.

**Requests that forced a search tool returned a 400 on Sonnet 5.5.**
Cause: forced `tool_choice` is one of that model's breaking changes from Sonnet 5. Claude Opus 5.5 rejects it too, so switching to that model does not avoid the error. Fix: stop forcing the tool.

**One more failure appeared in the advisor step.**
The team had kept Sonnet 5 as the advisor, the model consulted through the advisor tool. Sonnet 5.5 does not accept Sonnet 5, Claude Opus 4.8 or Claude Opus 4.7 in that role. Fix: choose an advisor outside those three.